High is the top named reasoning level in Apple's Foundation Models framework, yet Claude's effort scale continues with `xhigh` and `max`. A Swift developer who uses the beta Claude for Foundation Models package and wants that extra effort on just one request supplies a custom reasoning level spelled with the Claude effort name. The two forms are `.custom("xhigh")` and `.custom("max")`, each translated directly to the Claude level of the same name, provided the selected model takes that level.